Priya manages launches for a banking app. A new version needs to be set up, an abandoned one is cluttering the list, and she would like to hand this kind of chore to an AI agent. She wants to know which operations are available for the life of a release.

The Runway (runway.team) connector for Claude, which gives AI agents access to a team's Runway instance, includes four tools in this area:

- `create_release`
- `delete_release`
- `create_approval`
- `developer_reject_submission`

By their names, `create_release` and `delete_release` match Priya's two chores, while `create_approval` concerns approvals and `developer_reject_submission` concerns rejecting a submission as the developer. One of the connector's stated uses is having agents take actions to move releases forward, so after adding it to Claude she can ask an agent for these steps.